`key` is the field that carries the JSON key file of a Google Cloud service account in a Claude Tag Bundle credential of type `gcp_service_account_key`. The API never returns it. In the Claude API's beta Update Bundle Credential endpoint the field is optional, but it becomes required when the update changes another field of `auth` or lets the credential match requests that it did not match before.

```json
{
  "auth": {
    "type": "gcp_service_account_key",
    "key": "<JSON key file>",
    "subject": "user@example.com"
  }
}
```